By the fourth round of tuning, a developer can no longer recall what she did to the Claude-powered changelog summarizer in round two. Her memory says "something about tool descriptions," and several edits have since piled onto the same files.

In the default layout of an eval hill-climbing loop, which applies a change and reruns a fixed eval each round, round two's directory has the answer in two files:

```
v2/
  change.md
  change.patch
```

`change.patch` is the actual diff applied to the codebase that round, so it shows the exact lines. `change.md` comes from the analyzer, the step that read the train transcripts and proposed the edit, and it explains what changed and why. Every `vN/` round directory carries the same pair alongside that round's results.